Owen, a teaching assistant, built a small quiz bot for his students in Zoom Team Chat over a weekend. It has to remember which question each student is on. He wonders whether a plain variable is enough or whether he needs something heavier.

The Zoom plugin for Claude draws the line in its Team Chat samples reference by the bot's stage. Simple bots, the development kind, keep state in memory in a Map or Object:

```javascript
// Simple (development)
const userState = new Map();
```

Production bots keep state in a database, and the reference names PostgreSQL, MongoDB and Redis as examples. While Owen is still trying ideas, the Map matches the simple pattern. Once the quiz bot becomes a production tool for the course, the reference's pattern is to move `userState` into one of those databases.